A technical editor, Ruth, is cleaning up a large set of manuscript files and wants to see every line where an author left a to-do note. She needs the lines themselves, since file names alone would not show her what the notes say. Her agent runs on Anthropic's beta Managed Agents API, and the `grep` tool in the `agent_toolset_20260401` toolset fits the task: it searches file contents for a regular expression and returns the matching lines.

The tool's input type is `BetaManagedAgentsAgentToolset20260401GrepInput`. Its required field is `pattern`, a string holding the regular expression to search for:

```json
{
  "pattern": "TODO|FIXME"
}
```

The result for Ruth is the set of lines that match. An optional `path` field names a directory root to search under, defaulting to the runner's working directory.